A contractor, Yusuf, is documenting a client's homegrown wrapper around the Claude API. Two of its functions take a pair of IDs instead of one, and their names are too terse to tell him what they do. He looks at the URLs they build.

The functions map to two of the Claude API's organization MCP Tunnels endpoints, each addressing a single tunnel certificate:

```
GET /v1/organizations/tunnels/{tunnel_id}/certificates/{certificate_id}
POST /v1/organizations/tunnels/{tunnel_id}/certificates/{certificate_id}/archive
```

The first is Get Tunnel Certificate and the second is Archive Tunnel Certificate. Both paths hold `{tunnel_id}` for the tunnel and `{certificate_id}` for the certificate, which explains the two arguments. They differ in method and ending: fetching uses GET and stops at the certificate ID, while archiving uses POST and adds `/archive`. Yusuf's documentation names each function accordingly and notes that both endpoints are deprecated.